**Q: I only want to check the risks in a project I've already planned. Am I right that I don't need the whole scientific-problem-selection workflow in Anthropic's Bio-Research plugin?**

Yes. Skill 9, the meta-framework that runs Skills 1-8 as one complete workflow, names needing only risk assessment as an example of when to use an individual skill instead. Individual skills also suit a quick consultation on one aspect, updating one component of an existing plan, or teaching or learning one concept.

The complete workflow is recommended for starting a new project from scratch, a major pivot or reframe, a grant or fellowship application that requires systematic planning, thesis committee meeting preparation, startup company planning, or whenever you want a comprehensive, documented problem selection process.